A stream parser that looks for the target URL at the moment a fetch is announced will not find it. In Claude Messages API streaming, the announcement holds only `{"type": "server_tool_use", "id": "srvtoolu_xyz789", "name": "web_fetch"}` as the `content_block` of a `content_block_start` event. To get the web fetch tool's URL, the parser reads the later `content_block_delta` at the matching index, where it is JSON text inside the `partial_json` field of an `input_json_delta`:

```json
"delta": {"type": "input_json_delta", "partial_json": "{\"url\":\"https://example.com/article\"}"}
```